Field technicians use a Python tool that asks Claude to tidy their wind-turbine inspection notes, often over a weak hotspot. The developer wants to save the note locally and show "You appear to be offline" when the call never gets an answer, and show something different when the Claude API answers with an error.

The Python SDK class for the first case is `anthropic.APIConnectionError`. It represents an error with no response, such as a network failure or a timeout.

```python
client = anthropic.Anthropic()

try:
    client.messages.create(
        model="claude-opus-5-6",
        max_tokens=1024,
        messages=[{"role": "user", "content": "Tidy this inspection note"}],
    )
except anthropic.APIConnectionError:
    print("Connection failed")
except anthropic.APIStatusError as e:
    print(e.status_code, e.api_message)
```

Error responses that do arrive go to the `APIStatusError` branch. The example needs the latest SDK version. One limit applies to streaming: this connection branch might not catch a connection that drops mid-stream.